**Briefing: the two skills in anthropics/launch-your-agent**

Anthropic's launch-your-agent repository holds a main Claude Code skill and a companion. The main skill takes a technical founder from an interview through a build kit, launch, eval and iteration on Claude Managed Agents (CMA), adding a scheduled deployment if the agent should run on a clock. What gets built may be an internal worker, part of a product or a customer-facing agent.

**Layout.** The repo map dated 2026-06-15 placed the main skill in `.claude/skills/launch-your-agent/`. It consisted of a SKILL.md with 4 phases and a references/ folder containing interview, cma-api, examples-bank, overview-template with overview.css, and a build-sheet example. A separate file, `cma-primitives.md`, listed the CMA primitives and limits taken from the live docs, scheduled deployments among them.

**The companion.** `/wrap-up` lives in `.claude/skills/wrap-up/` and is responsible for the close-out and status check of a built agent. Its duties are the overview refresh, the primitives recap, the run log, tailored extensions and a hygiene sweep. It borrows the main skill's material through `../launch-your-agent/references/`. Phase 4 of the main skill first finalizes NEXT-DIRECTIONS, the file of planned upgrades, and then invokes `/wrap-up`.

**What the founder sees at the close.** The sequence is congratulations on shipping a managed agent, the overview page reopened, a primitives recap table with live IDs plus the run log, and 1–2 extensions tailored to the use case. The hygiene sweep stays quiet: it fixes things silently and raises only what the founder must act on. Cost notes are left out unless the founder asks, and the dashboard and recap always give the full model slug, such as `claude-opus-5-5`, never just "Opus-class".